`version` is an optional body parameter (an int32 number or null) of the beta Update Agent endpoint for Claude Managed Agents on Amazon Bedrock. It holds the agent's current version and prevents concurrent overwrites. The value comes from a create or retrieve response and must be at least 1 if specified. When `version` is supplied and does not match the server's current version, the request fails. When it is omitted or null, the update is applied unconditionally.

```json
{"description": "A general-purpose starter agent.", "version": 1}
```